A support engineer at a fitness startup is handed a ticket: the class bot tries to perform an action, nothing happens, and the log shows a code complaining that the call was used incorrectly. The arguments look fine to him.

In the Zoom Windows Meeting SDK that code is `SDKERR_WRONG_USAGE`. According to the SDK guide in the partner-built Zoom plugin, kept in Anthropic's knowledge-work-plugins repository, methods return it when they are called at the wrong time or with insufficient permissions. The guide's solution has three parts:

1. Check the method's documentation for prerequisites.
2. Verify that the app is in the correct meeting state.
3. Check whether the app is host or co-host, if the method requires that.

The engineer's next step is to note when in the meeting the failing call ran and what role the bot had, then compare both with the method's documented prerequisites.